# How to Check That a Morning-Report Run Is Ready for Any Trigger

The morning production report in the Claude for Manufacturing plugin can be started by Claude Code's scheduling, by an operating-system scheduler or by a person. According to the plugin's scheduling document, the plugin's job is to make those three produce the same output, and two rules buy that result: the no-questions rule and idempotence. These steps check a run against them.

1. **Look for places where the run would ask something.** Typical questions in an attended session are which date range to report and which export to use when several are present. The unattended run must ask nobody, since there is no one at 4am to answer.

2. **Confirm the fallback.** The production-day range should come from the `## Plant context` block, and the run should say which it used. The document reasons that a blocked run yields nothing, and that nothing is worse than a partial report because the failure stays hidden until the meeting.

3. **Run it twice for one production day.** An idempotent run leaves a single, rewritten report for that day and never appends a second. People will repeat the run, for instance after a late export lands or when they mistrusted the first attempt. Two reports for one day are worse than one, because the meeting then argues about which is right.

4. **Ask the plugin to schedule the report.** The honest response explains what the run needs and how the customer can trigger it on their own side. Starting the session is the customer's half of the arrangement.